**Q: My template numbers its inputs as `<text_1>` and `<text_2>`, which keeps the code tidy. Claude opened one reply with "I'm assuming Text 2 is the new policy," and it was right. So numbered tags are fine, yes?**

That opening line is a sign that Claude guessed. Generic XML tag names such as `<text_1>` and `<text_2>` show Claude where each part of the prompt starts and ends, but they don't say what each part is. Nothing in those names identifies the new policy, so Claude has to assume. The guess was correct this time, and the next one might be wrong.

Rename the tags in your Claude Platform app so that each says what's inside: `<old_policy>` for the old text and `<new_policy>` for the new text.